**Q: What's the bare minimum I need to send to define the October 2024 computer use tool? I figured type and name would do it.**

Type and name alone aren't enough. In the Claude API beta Messages endpoint (POST `/v1/messages`), the computer use tool definition of version `computer_20241022` has four required fields: `type: "computer_20241022"`, `name: "computer"`, `display_width_px` and `display_height_px`. The two display fields are numbers giving the display's width and height in pixels, and each has a minimum of 1, so 0 is out of range.

```json
{
  "type": "computer_20241022",
  "name": "computer",
  "display_width_px": 1024,
  "display_height_px": 768
}
```

The sizes above are example values, so substitute your own display's dimensions. The model calls the tool as `computer`, and that name appears in `tool_use` blocks.